A publishing team's backend, run by Chloé, lets unfinished answers continue up to three times. The monthly digest needs more room than that, and the headline suggestions should never continue at all. She does not need separate clients.

`BetaAutoResumeMiddleware`, the Anthropic Ruby SDK's beta middleware that finishes turns that stop early, takes `max_resumes` (the most times to resume one turn), `should_resume` (called each time to decide), or both. A turn that reaches the limit is returned as it is.

For other limits on one call, another instance goes in `request_options`, and the last one added applies:

```ruby
client.beta.messages.create(
  model: "claude-sonnet-5-6",
  max_tokens: 1024,
  messages: [{role: :user, content: "Write the monthly digest."}],
  request_options: {middleware: [Anthropic::BetaAutoResumeMiddleware.new(max_resumes: 6)]}
)
```

For the headline call, Chloé passes `resumption: {type: :disabled}`, which turns the middleware off for that call.